Ravi's field inspection app in Claude has a photo capture screen and a "copy report ID" button. He plans to add his company's web dashboard in a separate screen and assumes the camera is unaffected.

In an MCP App, once Claude allows an origin for a view (a rendered instance of the app's UI), that view loses the camera, microphone, location and clipboard write. The sites it embeds can't use them either. Requesting them in `_meta.ui.permissions` doesn't bring them back.

The loss can reach views that embed nothing. For a directory connector, one listed in the Connectors Directory, Ravi should plan for the other views to lose these features when the listing allows an origin. For a custom connector, added by URL, he should plan for every view to lose them. His photo screen and copy button need alternatives.